A tutor building her own lesson file names one entry after her word list and expects it to come out as a formatted vocabulary table. She asks whether certain names trigger special formatting.

In `lesson.json`, the content file of the `k12-lesson-plan-creation` skill in Anthropic's anthropics/k12-teacher-skills repository, only one key name does. The key `standard` assembles the identity fields `standard_code` and `standard_text` into the target-standard callout:

```json
{"type": "from_shared", "key": "standard"}
```

Every other key name in the `shared` registry carries no special rendering. A vocabulary list, a misconceptions table or an exit-ticket sort is something the author composes out of ordinary blocks. For her word list, the tutor has to build the blocks herself and register them under her chosen key. The file `references/example_lesson.json` shows the patterns for these items.